Retirement of Claude Mythos 5.2 is set for no sooner than November 9, 2027. The date is a lower bound: it is the earliest point at which the model could be retired, and it falls one year after the model was released on November 9, 2026. Mythos 5.2 has the status "Active (verification required)", which reflects that only organizations verified through Anthropic's verification programs can use it.